**We use strict tools. After a broken stream the helper still holds an assistant turn with tool calls in it. Run them or not?**

Don't run them. The Claude SDK helper for message threads (beta) keeps the finished blocks of a dropped stream, and ordinarily, when that kept part ends in tool calls, you answer them in your next message. That rule changes when the request has a strict tool or a JSON output format.

In that case, don't continue the thread either. Take `thread.params`, and if its `messages` end with the kept `assistant` message, remove it. Then create a new thread that omits the response and ends with your own last message. This is the same procedure used for a `schema_enforcement_failed` stop on models later than Claude 5.5.